**A request rejected by the organization's own rules**

Imani, a platform engineer at a logistics firm, runs a script against the Claude API's Workspaces endpoints. One call comes back with HTTP 400, and she wants to know which rule stopped it and who can change that rule.

The response carries this code:

```
error_code: "workspace_policy_violation"
```

It means the request breaks the organization's Workspace Policy. The error message says which rule the request broke, so Imani reads that first. The policy itself is managed in the Console, where an organization admin can see it and change it. Imani is not an admin. She can adjust her request to fit the rule named in the message, or she can ask an organization admin to open the policy in the Console and review it.